# Worked Example: Two Chat Engagements in a Zoom Contact Center Integration

This example applies the context-switching contract from the Contact Center architecture document in the partner-built Zoom plugin, part of Anthropic's knowledge-work-plugins repository. It follows an integration that handles two chat engagements, called A and B here.

**What is stored.** The document's Engagement State Layer holds three things: the current `engagementId`, the engagement status (`start`, `hold`, `resume`, or `end`), and draft data scoped to the engagement. Since the contract names `engagementId` as the primary state key, the integration keeps a separate record for each engagement.

**Where it is stored.** The Persistence Layer provides a transient per-engagement cache, in either frontend local storage or a backend session store. This example uses local storage. Backend persistence, which is optional and meant for long-running workflows and compliance logging, is left out.

**The sequence.**

1. Engagement A reaches `start`, and a draft is saved under A's `engagementId`.
2. The context changes to engagement B. The contract forbids assuming a single engagement in memory for messaging channels, so A's record stays in the cache while B gets its own.
3. The context changes back to A. State is restored on every engagement context change, so the integration looks up A's `engagementId` and brings back A's status and draft.
4. Engagement A reaches `end`. The integration runs its end-state logic, and only when that logic is complete does it clear or archive A's state. B's record remains under its own key.

An integration that kept one shared draft would have lost A's text once a draft was written for B, and one that cleared A's record the moment `end` arrived would have removed state before its end-state logic finished.